**`claude doctor`: API connectivity section**

`claude doctor` gained an API connectivity section in Claude Code 2.1.331, released November 23, 2026. The section reports whether the API can be reached and gives the HTTP status or the error alongside that result. If no test was run, it states the reason instead.

```
claude doctor
```